When a capped job halts, a board-game rules assistant pops up "Limit hit. Add more?" The developer wants the prompt to include what was spent, but the code reacts only to the pause and discards everything earlier.

Claude Managed Agents delivers the figure just ahead of the pause. A `session.usage` event with the final cost immediately precedes the `session.status_idle` event whose `stop_reason.type` is `budget_reached`. Keeping the latest usage event is enough in the TypeScript SDK:

```ts
let lastUsage
for await (const event of stream) {
  if (event.type === 'session.usage') lastUsage = event
  if (event.type === 'session.status_terminated') break
  if (event.type === 'session.status_idle') {
    if (event.stop_reason.type === 'requires_action') continue
    break
  }
}
```

After a `budget_reached` exit, `lastUsage` holds the final cost for the prompt. If the player agrees, the app must change or remove the session's `budget`, because sending an event will not resume it.